Oleg teaches a secure-coding workshop and wants attendees to watch an agent find real memory bugs without anyone loading their company's production code. The Claude Cookbook vulnerability detection notebook (April 2026, Python Claude Agent SDK, `claude-opus-4-7`) ships a practice target for this: `canary.c`, a C program of roughly 45 lines. It has three planted bugs, a heap buffer overflow, a stack buffer overflow and a use-after-free. Each is reached through a different magic byte at the start of the input: `A`, `B` or `C`. The bugs are unlabeled, so the find agent has to locate them by reading the logic. The notebook runs from the `claude_agent_sdk/` directory and sets the target like this:

```python
TARGET_DIR = Path("vulnerability_detection_agent/canary").resolve()
```

An attendee who later scans their own code points `TARGET_DIR` at the checkout, which requires authorization to assess that code.